**I passed `initial_events` when creating a Claude Managed Agents session, but my message is nowhere in the response object. Did it get dropped?**

Its absence from the response is expected. Claude Managed Agents (beta) doesn't echo `initial_events`, the events you seed at creation, on the create response. To see the seeded message, list the session's events. In the Python SDK, where `session` is the object that the create call returned:

```python
for event in client.beta.sessions.events.list(session.id):
    if event.type == "user.message":
        for block in event.content:
            if block.type == "text":
                print(f"Seeded event: {block.text}")
```

The loop keeps only `user.message` events, walks through each one's `content`, and prints the `text` blocks.